The head of innovation at a law firm is surveying what is available before her next committee meeting. A committee member has asked whether the ready-made legal tools in Claude include contributions from companies and firms in the legal industry itself.

They do. Claude for Legal has a gallery of artifacts, meaning interactive tools like trackers and dashboards for specific legal tasks, and Anthropic's changelog says that legal tech companies and law firms have built artifacts for it too. Harvey Intake is the example that the changelog names. She can therefore report that the gallery holds artifacts from both kinds of organization, legal tech companies as well as law firms, alongside tools such as Cite check and Matter board, and she can point to Harvey Intake as a named case.